**Decision guide: picking `QUERY` or `SMART_RECORDING` in a Windows Zoom Meeting SDK app**

AI Companion is Zoom's group of AI-powered meeting features. The AI Companion guide for the Zoom Meeting SDK on Windows, shipped in the partner-built Zoom plugin for Claude within Anthropic's knowledge-work-plugins repository, tabulates three of them: `QUERY`, `SMART_RECORDING` and `SMART_SUMMARY`. This guide weighs the first two by asking what the app should do and which asset, or generated output, should result.

**Do users need to ask questions about what was said?** Choose `QUERY`. It is the AI Q&A feature for the meeting, and a transcript is what it generates. Its helper, `IMeetingAICompanionQueryHelper`, also exposes legal notices that the app displays when they are available (`queryHelper` below is that helper):

```cpp
bool isAvailable = false;
queryHelper->IsAICompanionQueryLegalNoticeAvailable(isAvailable);
if (isAvailable) {
    const zchar_t* prompt = queryHelper->GetAICompanionQueryLegalNoticesPrompt();
    const zchar_t* explained = queryHelper->GetAICompanionQueryLegalNoticesExplained();
    // Display legal notice to user
}
```

**Is the goal a recording?** Choose `SMART_RECORDING`. It provides AI-enhanced recording, and its output is a recording with AI insights.

**Working backward from the asset.** A requirement for a transcript points to `QUERY`, while a requirement for a recording that carries AI insights points to `SMART_RECORDING`.

**Check the conditions first.** Whichever feature is chosen, the guide requires that it be enabled in the Zoom account's settings and that the meeting status be `MEETING_STATUS_INMEETING`. Starting a feature also takes host privileges.